Owen keeps opening his Claude Code sessions by typing "remember, we write TypeScript here" as the first message. He would like that instruction in place from the start while keeping Claude Code's standard behavior.

The `--append-system-prompt` flag adds custom text to the end of the default system prompt, the standing instructions Claude works under:

```bash
claude --append-system-prompt "Always use TypeScript"
```

Because the text is appended, the default prompt remains. When Owen's list of rules outgrows a single line, he can move it into a file and use the companion flag `--append-system-prompt-file`, which loads the text from that file and appends it to the default prompt in the same way:

```bash
claude --append-system-prompt-file ./extra-rules.txt
```